Claude Security, Anthropic's codebase scanning product that runs on Claude Mythos 5.1, reasons through code "like a skilled security researcher," according to Anthropic. The company says the product scans code in parallel, understands context, and traces data flows across files. Anthropic also says it identifies complex vulnerability patterns that involve multiple components, which traditional scanners might not detect.